**Q: New to this. I think Claude can add and remove people on a Zoom whiteboard through the plugin, not just make boards. Have I got that right?**

You have. Zoom Whiteboard for Claude, listed in the Claude marketplace, has four tools for a whiteboard's collaborators, the people who work on that board. Adding people uses `add_collaborators_for_a_whiteboard`, and removing one uses `delete_a_whiteboard_collaborator`. Two more tools complete the set: `get_collaborators_of_a_whiteboard` retrieves a board's collaborators, and `update_a_whiteboard_collaborator` updates one of them. Note the wording of the names when searching for them: the add and get tools use the plural "collaborators", while the update and delete tools use the singular "collaborator".